**Claude's claims of tool access versus explicit integration**

Claude's own statement that it can use a tool does not prove that the access exists. Claude can sometimes hallucinate its capabilities, saying it has abilities it does not have, so its word is not reliable evidence on this point. The deciding factor is explicit integration: a tool or piece of software that has not been explicitly integrated is unavailable to Claude.